An administrator is leaving a camping-gear manufacturer, and the internal-tools developer wants a handover note listing every security control that she signed. His draft treats each empty sign-off field as "never touched".

That reading is unsafe. In the response from the Claude Compliance API's `GET /v1/compliance/organizations/{organization_id}/security_posture`, a `null` `attestation` does not prove that nobody attested, because some attestations are left out:

- Failed attestations are never shown, on manual or automatic controls.
- Completed attestations on automatic controls are never shown.
- Information-only controls show no attestation of any value.
- An accepted risk on an automatic control is `null` while the check passes on the accepted value.

The Activity Feed also records attestations of the kinds that the response omits, so the developer should consult it for the handover note. For the empty fields, "none shown" is an accurate label.